In the litigation-legal plugin's `cold-start-interview` skill (anthropics/claude-for-legal on GitHub), two in-house terms have defined solo-practice equivalents for use when writing a solo practice profile. A "board memo" becomes a "client update letter." The translation of "reserve methodology" depends on which side the lawyer represents: it is a "case-value read" for plaintiff work and an "exposure read" for defense work.